"Claude with Google Cloud's Vertex AI" is a course offered by Claude Academy at academy.claude.com. It is organized into nine sections, in this order: Accessing Claude with the API, Prompt evaluation, Prompt engineering techniques, Tool use with Claude, Retrieval Augmented Generation, Features of Claude, Model Context Protocol, Agents and workflows, and a Final assessment. The first eight sections contain lessons on their topics, while the last one holds the final assessment quiz.